**Briefing: Questions About the Evaluator-Optimizer Pattern**

*What is the pattern?*
In Anthropic's guide "Building Effective AI Agents," an evaluator-optimizer workflow pairs two AI systems. The first produces content and the second judges it and returns feedback, in a cycle that continues until quality standards are met.

*What does it gain and what does it cost?*
The guide says the pattern brings significant improvements, on the condition that it is properly implemented. The price is higher token costs.

*Which conditions make it a good choice?*
Two are named together. Clear evaluation criteria must exist, and iterative refinement through AI feedback loops must provide demonstrable value.

*Where does it do best?*
The guide says it excels at content creation that requires nuance, such as literary translation, at code generation with security requirements, at professional communications where tone matters, and at research tasks needing multi-step reasoning with validation.

*When are extra rounds of revision not worth running?*
The guide advises skipping the pattern if the first attempt is already good enough to meet requirements, or if a deterministic solution to the problem exists. The same advice holds when time and cost constraints outweigh the quality improvements, and when performance degradation outweighs the benefits.

*What weaknesses on the evaluating side rule it out?*
Subjective or unclear evaluation criteria are one, which mirrors the requirement for clear criteria. The other is an evaluator that lacks the domain expertise needed to give meaningful feedback. In either case the guide's advice is to avoid the workflow.